Voyage AI by MongoDB offers embedding models of the kind used to build Retrieval Augmented Generation (RAG) for a Claude support chatbot. An embedding model converts information into vector representations. With the information in that form, the application can dynamically retrieve what is relevant to the customer's current query, and it no longer has to include all possible context in every prompt.